Validation of a CMEK (customer-managed encryption key) external key config against the customer's own KMS, or key management service, is logged in the Claude Compliance API activity feed as `org_external_key_validated`. Other changes to such a config have their own types. A new config produces `org_external_key_created`, an edit produces `org_external_key_updated`, and a deletion produces `org_external_key_deleted`.